# Which Claude for Government key does your tool need?

Scripts can read Claude for Government audit events and usage data without a person signing in. The right key depends on what the tool reads and how many organizations it covers. A tenant is the level above organizations, and it can contain several of them.

| The tool needs | Key to use |
| - | - |
| Audit events for one organization | Admin API key with **Compliance activity feed** |
| Usage and cost for one organization | Admin API key with **Usage and cost reports** |
| Both, for one organization | Admin API key with both choices selected |
| Audit events for every organization in the tenant | A tenant-wide key for the Compliance API |
| Usage and estimated cost across organizations in the tenant | A tenant usage key |

The first three rows are created in the organization admin portal. Such a key is read-only and sees only the organization where it was created, which is why the cross-organization cases need a different key.

**If a choice can't be selected:** Owners, Primary Owners, and tenant administrators can pick **Compliance activity feed** only while the **Compliance API** setting is on, and **Usage and cost reports** only while the **Analytics API** setting is on.

**If the tool needs per-person spending:** an organization key with **Usage and cost reports** calls the Analytics API and can read each member's usage and estimated cost by the hour, along with the member's name and email address.

**If the tool needs what people wrote:** neither choice provides it. The Compliance API and the Analytics API don't return conversation content, files, or anything that users type into Claude.